An IT administrator at a university lab was drafting a block list and worried about spelling. A model can appear under a plain ID, a dated ID, or a provider-specific ID, and he had started collecting all of them in a spreadsheet.

He can drop the spreadsheet. In Claude Code's `deniedModels` setting, which blocks models through managed settings only (v2.1.283 or later), one model ID such as `"claude-opus-5-5"` covers that version however it is spelled, dated and provider-specific IDs included. A family alias reaches further: `"opus"` blocks every model in the Opus family.

```json
{
  "deniedModels": ["opus"]
}
```

Three entries do nothing in this array. Claude Code ignores `best`, `opusplan`, and `default`, so he should list family aliases or model IDs instead of those.